**Writing a quota tracker in C#. Should I keep one counter per `InferenceGeo` value for our Claude API calls?**

Keep a single counter that covers every geo setting. Claude API rate limits are shared across all values of the `inference_geo` parameter, so a request sent with `"us"` and one sent with `"global"` spend capacity from the same pool. Separate counters would make it look as if you had twice the room that you really have.

The spelling depends on the SDK language. C# and Go write `InferenceGeo`, Java and PHP write `inferenceGeo`, and the base name is `inference_geo`. The pooling works the same way whichever spelling your code uses.